Two weeks after measuring their property-management assistant, a developer is ready to test a redesigned version. A teammate suggests pointing the new version at a different model while they are at it, since the config file is open anyway.

The baseline step of Anthropic's single-agent-loop-kit skill rules this out for the comparison. It tells Claude to pin the model: write the exact model id in `PLAN.md`, the kit's plan file, and use that same id for every variant. A variant is one named version of the system run against the eval, such as `baseline` for the unchanged system. The reason the step gives is that a comparison across two models measures the models, not the change. If the redesign and the model both move at once, the score cannot show whether the redesign helped.